**A cross-machine approval prompt that `false` couldn't remove in older Claude Code**

On Claude Code releases earlier than v2.1.361, a project that required approval for cross-machine `SendMessage` messages in its `.claude/settings.json` kept that requirement no matter where a `false` was written. The `--settings` flag, the local settings file, and managed settings all failed to cancel it, because the project's `true` outranked every `false`. The Boolean involved was `isolatePeerMachines`.